A consultant assembling a briefing on AI vendors wanted a customer's own words about model quality, from someone who leads the engineers building on it. Anthropic's customer case study on Slack quotes Ananya Helmich, VP of Software Engineering at Slack. "Anthropic has been instrumental as we've built our AI solution," Helmich said. The quotation continues: "The exceptional quality and high performance of Claude models empower us to build AI-driven solutions that truly make a difference for our customers." The statement makes two points. The first is about Anthropic's role while Slack built its AI solution, and the second is about the quality and performance of Claude models. The consultant cited both as Helmich's assessment, published in Anthropic's case study.